At a publishing company, an editor's favorite Claude Code add-on is useful in every way but one: it writes files that the administrator, Owen, would rather it didn't. Banning the whole add-on seems excessive to him.

The add-on is a mod, a plugin that runs code inside Claude Code, and Owen's organization can deploy a policy mod that handles most mods API calls by name, to record or refuse them. A hook on the `fs.write` event receives other mods' `$.fs.write` calls. To block one call and leave the mod loaded, the hook returns `{ deny: 'your reason' }`, after checking who made the call:

```javascript
on('fs.write', async ($, e, next) => {
  if (next.origin.plugin === 'reader') return { deny: 'This mod may not write files' }
  return next(e)
})
```

Here `next.origin.plugin` names the mod that made the call, and other mods' writes go ahead through `next(e)`.